**Questions and Answers Before Adding Fireflies to Claude**

*What does the Fireflies connector do?*
Listed in the Claude marketplace, it enables Claude to search a user's Fireflies meetings, summarize them and act on them. It also lets Claude send Fred, the Fireflies AI assistant, to work across every call.

*Which meetings can Claude see?*
Only those the user is already able to access. Claude works within the Fireflies permissions that the user has.

*Does the Fireflies plan matter?*
It matters for some tools, which the listing says depend on the plan.

*What does Fred deliver?*
By the Fireflies listing's account, Fred hands back finished work, which may be an answer, a report, a brief, a follow-up draft or a PDF. It also takes action when asked to, by booking a meeting, sending a message or updating a record in a connected app. Using Fred requires keeping the Fred permissions checked when connecting, and Fred sessions can use AI credits.

*Can more than one Fred job run at a time?*
Yes. Because Fred runs in the background, Claude can have several sessions open together. Follow-ups can go into the same session, and Claude can continue a session that the user started in the Fred app.

*Which tool names relate to Fred, users and channels?*
Just one listed tool has the `fred_` prefix, and it is `fred_session_create`. The list also contains `fireflies_get_user`, `fireflies_get_usergroups`, `fireflies_get_user_contacts`, `fireflies_list_channels`, `fireflies_get_channel` and `fireflies_get_rule_executions`, alongside the tools for reading and changing meetings.